**Question:** My company buys everything through Azure. Can we use Claude that way, and would we be stuck with a stripped-down API?

**Answer:** You can, through Claude in Microsoft Foundry, which launched on November 18, 2025. It brings Claude models to Azure customers, with billing handled by Azure and authentication done with OAuth.

The launch gave access to the full Messages API, including:

- extended thinking
- prompt caching, in both the 5-minute and 1-hour durations
- PDF support
- the Files API
- Agent Skills (folders of instructions, scripts, and resources that Claude loads for specialized tasks)
- tool use

An application that depends on caching, PDFs, or tools can therefore use those features in Microsoft Foundry while the spending appears under Azure billing.